`context_limit` is a constructor parameter of `InstantCompactingChatSession`, the Python class in the Claude Cookbook's "Session memory compaction" recipe. It marks the point, in tokens, at which the conversation is compacted so that it does not exceed model limits. Compacting here means swapping in the session memory, a summary already built in the background. The demo's default is 12000.

```python
context_limit: int = 12000,
```

```python
self.context_limit = context_limit
```